A graduate student has downloaded the report from her survey analysis and is about to close her notebook. She isn't sure whether the hosted sandbox that did the work needs any cleanup.

For Claude Managed Agents, the closing step is to archive the session. A session is a running agent instance within an environment, and archiving it releases its container. In the Anthropic Python SDK, one beta call does it:

```python
client.beta.sessions.archive(session.id)
```

The Claude Cookbook data analyst example places this call after the output file `report.html` has been retrieved with `client.beta.files.download`, so she should download first and archive second. The agent (model, system prompt and tools) and the environment (the container template) are separate objects meant for reuse. Her next analysis starts a new session with the same agent and environment.